Every call you make to the Claude API on behalf of an end customer should say whose it is, whether it is a Messages call, a token count, a Message Batch or an OpenAI SDK compatibility request. Look up the signed-in customer in your own records and take the `uprof_` ID of their user profile, not your internal identifier. Never trust an ID supplied by their client, or someone could pass their traffic off under a different customer's profile. The ID travels in the `anthropic-user-profile-id` header.